**Reasoning through a calendar: when is a week's access report complete?**

An eligible organization has Access Transparency enabled at 10:00 on a Monday in a week without holidays. The feature writes `anthropic_access` events (Anthropic personnel viewed covered content) and `cmek_preserve` events (Anthropic preserved content) to the Compliance API Activity Feed. An analyst wants a report covering Monday through Friday.

*Where does the report start?* Monday, the enablement date, is the start of reliable coverage, with a footnote: content might not be covered until up to 2 hours after enablement, here 12:00. An event about a message from the previous week could still appear, since content in the retention window might generate events when accessed. Anthropic gives no guarantee for such content, so the report cannot claim completeness for it.

*Which field places an event in the week?* Use `accessed_at`. On `anthropic_access` it is the time of the human access, and on `cmek_preserve` it is the time of preservation. The `created_at` field is when Anthropic recorded the event.

*Can the report close on Friday evening?* No. Events are delivered within 2 business days of what they record, so a view on Friday afternoon might not arrive until the following Tuesday afternoon. The same delay makes the feed unsuitable for real-time alerting.

*Will the daily collector have everything?* Only if its `created_at` windows overlap. These events usually surface soon after `created_at`, but the Activity Feed's normal 1-minute indexing lag does not apply to them, and one can surface up to 2 business days late. An event created Friday and indexed Tuesday is missed by back-to-back daily windows. Starting each window at least 2 business days before the previous one ended catches it.